"We turned on read-only, so how did this change?" asks the operations lead at a ferry operator. Her developer had set the crew-scheduling channel so that Claude answered only when called by name, and now Claude reads along and replies unprompted.

Nothing malfunctioned. The setting involved is `reply_mode`, shown in claude.ai as **How Claude participates**, and Claude Tag read-only mode doesn't lock it. When a person chooses a mode in Slack or in claude.ai, that choice replaces the stored value. Here someone swapped `mention_only` for `automatic`.

The developer can check the channel's current `reply_mode` with a read through the Claude Tag API, which is in beta for Claude Enterprise organizations only and uses the header `experimental-claude-tag-2026-10-21`. Any stored mode, including `{"type": "mention_only"}`, should be treated as something that people can replace again later.